**Q: My services are split between Go and PHP, and a coworker warned me that one of Anthropic's Claude API SDKs is still in beta. Is it one of ours?**

Neither is. Rust is the client SDK in beta. Anthropic's full set of client SDKs for the Claude API covers eight languages: Python, TypeScript, C#, Go, Java, PHP, Ruby, and Rust. An SDK here is a language library that makes the API's HTTP calls for you and adds helpers such as an auto-paginating iterator for list endpoints.

You may see `beta` in method paths even in the other seven SDKs, for example Go's `client.Beta.Sessions.ListAutoPaging()` or PHP's `$client->beta->sessions->list()->pagingEachItem()`. Those calls use the Sessions API, which is itself in beta. That status is separate from the Rust SDK's beta label.